# Troubleshooting: the `Large workflow` warning in Claude Code

**Symptom.** While a dynamic workflow (a background script coordinating many subagents) is running, its progress line in the task panel below the input box reads `Large workflow`.

**Cause.** One of two thresholds was crossed: the workflow scheduled more than 25 agents, or its projected token total went past 1.5 million.

**Is the run paused?** No. The warning is advisory and puts no limit on the run. To end the run, open `/workflows`, the view the warning points to, and stop it there.

**The warning appeared with far fewer than 25 agents.** Check whether you chose a size guideline, the setting that tells Claude how many agents to aim for. A guideline you select yourself substitutes its own agent count for the 25-agent threshold. The counts are fewer than 5 agents for `small`, fewer than 10 for `medium` and fewer than 50 for `large`. The fourth value, `unrestricted`, gives no guideline and lets Claude size the workflow to the task. Selecting `small` or `medium` yourself therefore lowers the agent threshold, and selecting `large` raises it. The built-in default guideline has no such effect: if you never picked a value, the threshold stays at 25.

**A very large run showed no warning.** See whether ultracode, which users turn on with `/effort ultracode`, is active in the session. Sessions with ultracode on don't show `Large workflow`, because enabling ultracode already opts you in to large runs.